Responsibility for checking a Claude Tag gateway's configuration stays with the customer, because no Anthropic review takes place. What protects a deployment is the console's connection check together with whatever verification the customer performs. An admin who connects a gateway therefore should not expect anyone at Anthropic to inspect its subject mappings. This statement comes from the README of anthropics/claude-tag-wif-gateway-sample, the sample custom gateway for Claude Tag, which says "the connection check and your own verification are the safeguards."